A freelance marketer who lives in her terminal wants her coding agent to produce ad creatives for a client, instead of her clicking through a web app for every asset. The tool built for that is `@quickdesign/cli`, the command-line interface for QuickDesign (quickdesign.io), distributed through npm. Its README says it was built so that anyone, or any Claude Code agent, can drive the full QuickDesign stack from a terminal, so both she and her agent can type the same commands.

She came across it in the `quickdesign` folder of Anthropic's GitHub repository `anthropics/claude-plugins-community`, a read-only mirror of the community plugin marketplace. That repository carries a deprecation warning: it will be archived and then deleted, and plugins should be found at claude.ai/plugins instead. The CLI itself installs from npm:

```bash
npm install -g @quickdesign/cli
```